An engineering manager at an online retailer wants to break Claude Code usage down by person and team. She has been matching anonymous usage numbers against a spreadsheet of laptop owners.

With the Claude apps gateway, that identity is already in the telemetry. In Claude Code sessions signed in through `/login`, the CLI stamps each OpenTelemetry export with three attributes: `user.id`, `user.email` and `user.groups`. It reads them from the JWT, the signed token that the gateway issues at sign-in. She can group by `user.email` for individuals and by `user.groups` for teams.

One gap remains: events that Claude Code logs before the developer signs in don't carry this identity.

Like all OpenTelemetry data from Claude Code, these attributes go only to destinations her organization configures, never to Anthropic.